**Flag by flag: the `az keyvault key create` command for Claude CMEK**

One Bash command creates the Azure Key Vault key that Claude uses as a customer-managed encryption key (CMEK). In the Azure portal, switch Cloud Shell to Bash before running it.

```bash
az keyvault key create \
  --vault-name <your-vault-name> \
  --name <your-key-name> \
  --kty oct-HSM --size 256 \
  --ops wrapKey unwrapKey \
  --tags anthropic-org-<ORGANIZATION_UUID>=true
```

**`--name`** must be unused by any other key in the vault. Given an existing name, the command adds a version to that key instead of making a separate one. That matters most for an RSA key already serving CMEK: it must not receive an AES version, because moving an existing key to AES isn't currently supported.

**`--kty` and `--size`** choose among three types and are the only flags that differ between them:

| Flags | Key | Vault tier |
| --- | --- | --- |
| `--kty oct-HSM --size 256` | AES, hardware-protected | Premium |
| `--kty RSA-HSM --size 3072` | RSA, hardware-protected | Premium |
| `--kty RSA --size 3072` | RSA, software-protected | Standard or Premium |

RSA keys may be larger than 3072 bits but not smaller. Anthropic strongly recommends 256-bit AES for every new key.

**`--ops`** restricts the key to wrapping and unwrapping.

**`--tags`** carries your Anthropic organization ID: the UUID in lowercase, minus the `org_` prefix. Find it at platform.claude.com/settings/organization in the Claude Console, or in claude.ai under **Organization settings > Organization and access**. A key you already own can be used instead of a new one, provided this tag is added to it first.